A key with wide permissions is a poor thing to store for Claude's use in Slack, since any person who can work with Claude where the Bundle is attached can direct Claude to use it. Limit the secret to the access Claude needs. The default reach of a Claude Tag Bundle credential is broad: all HTTP methods, and all paths on the hosts in `allowed_hosts`. Sending path prefixes narrows the paths, and with none sent the response shows `"path_prefixes": []`. The Claude Tag API involved is in beta and Claude Enterprise only.